**`/claude-security:install-cli`**

`/claude-security:install-cli` is a Claude Code command from the Claude Security plugin. It is how you add the plugin's `claude-security` shell command, which runs vulnerability scans from a terminal, to your `PATH`. Enter it in Claude Code and then follow what it prints:

```text
/claude-security:install-cli
```

The shell command itself is for Linux, and for Windows with `--no-sandbox`; it isn't supported on macOS or WSL 2.